**Planning memo: one host, two sessions, one memory store**

*Request.* The team wants two Claude Managed Agents (beta) sessions to run simultaneously on one self-hosted worker host, both attached to the same memory store.

*Obstacle.* Sessions on one filesystem collide when they use the same store path. The worker writes `something already exists at the memory store's path` to its log. Concurrent use is possible only if sessions that share the store are isolated from each other.

*What the blocked session looks like.* A worker that cannot mount a store when it claims a session logs the failure and fails the work item. The session then shows `idle` with stop reason `requires_action`, and it emits no error event.

*A second cause of the same message.* A worker killed before teardown leaves its store directory behind, and the next session finds the path occupied. The two causes need opposite responses, so check first whether any worker still runs a session on that path.

- If one does, leave the directory alone. That worker removes it when it is done with the session.
- If none does, delete the directory named in the log line. Unsynced edits inside it are lost.

With the path free, send a `user.interrupt` event. The session's work goes back on the queue, and whichever worker claims it next attempts the mount again.

*Operating cost by host type.* If we keep long-lived hosts, every killed worker means clearing its leftover directory under `/mnt/memory/` before another session attaches that store. Sandboxes discarded after a single session have no such cleanup.